**Haiku 4.5 versus Haiku 5.5 for a tool loop on Foundry or Google-managed Google Cloud: any difference in getting Claude to think after each tool result?**

Yes, in both status and setup. The feature is interleaved thinking, and the picture is identical on Claude Models on Google Cloud (Google managed), Microsoft Foundry (hosted on Anthropic) and Microsoft Foundry (hosted on Azure).

Claude Haiku 5.5 has Available status on the Messages API, where interleaved thinking is on by default as part of adaptive thinking.

Claude Haiku 4.5 has it in beta. The request has to use extended thinking, which is deprecated, and also send the `interleaved-thinking-2025-05-14` header. With either piece missing, Claude Haiku 4.5 doesn't think between tool calls.